Content mode (`traces.content_mode` set to `content`) makes the Anthropic SDK include prompts and responses in OpenTelemetry spans, with a condition for streams. A streamed request's `anthropic.messages.create` span has the model response only when the stream is read with `messages.stream()` or its language equivalent: `Messages.NewStreaming()` in Go, `messages().createStreaming()` in Java, `Messages.CreateStreaming()` in C#, `messages->createStream()` in PHP, and `create_stream(params).accumulate()` in Rust. If the response is missing from the span, check which method reads the stream.